**Content block rules that got stricter in Messages API `2026-10-21`?**

Two placements became 400 errors in Claude API version `2026-10-21`. Content blocks are the typed pieces, such as `text` or `document`, that make up a message.

1. A `document` block placed directly in an `assistant` message is rejected.
2. A `text` block whose `citations` array is non-empty is rejected in a `user` message. That holds when the block sits directly in the message and also when it is inside a `search_result` block.

When reviewing request code for this version, look at `assistant` turns for `document` blocks, and look at `user` turns, including the contents of every `search_result` block, for `text` blocks with entries in `citations`.